A verification subagent is a dedicated agent whose sole responsibility is testing or validating the main agent's work. Anthropic's article "Building multi-agent systems: When and how to use them" (January 23, 2026) says the pattern consistently works well across domains. It succeeds because it sidesteps the "telephone game," the loss of fidelity that occurs as agents hand information to each other. Verification requires minimal context transfer by nature, so a verifier can blackbox-test a system without the full history of how it was built.